A graduate student sets up a request filter for her lab's research agent on a machine with an old Bun install. It quits at once with exit code 2 and a complaint about versions.

`srt-proxy`, the standalone HTTP proxy in Anthropic's Sandbox Runtime (srt), needs Node 22.12 or later, or Bun 1.4 or later (1.4.4 with `--parent-proxy`). An older Bun cannot take a handed listening socket and cannot terminate TLS in-process. She passed `--ca-fd`, which supplies the TLS-termination CA, so the proxy refused to start and wrote this to stderr:

```
srt proxy: tlsTerminate needs Node, or Bun 1.4 or later (this is Bun <version>)
```

On that older Bun, dropping `--ca-fd` and using a loopback `--listen` address lets it run, but it then serves plain HTTP only and refuses every CONNECT. For TLS termination she has to upgrade Bun or switch to Node.